`RUNBOOK.md` in the `build-zoom-virtual-agent` skill is a 5-minute preflight and debugging checklist for Zoom Virtual Agent. The skill belongs to the partner-built Zoom plugin for Claude in anthropics/knowledge-work-plugins. Alongside the runbook, it links six supporting files on architecture and lifecycle, high-level scenarios, versioning and drift, samples validation, environment variables, and common drift and breaks:

```
concepts/architecture-and-lifecycle.md
scenarios/high-level-scenarios.md
references/versioning-and-drift.md
references/samples-validation.md
references/environment-variables.md
troubleshooting/common-drift-and-breaks.md
```